Proofreading a 20-page alumni report, Declan keeps finding small mismatches. Some headings capitalize every word and others only the first, dates appear in two formats, and an abbreviation shows up before anyone explains it.

Details like these belong to the Style Guide Compliance check in the `brand-review` skill of Anthropic's Marketing plugin, which applies when brand guidelines are configured. It covers grammar and punctuation per the style guide, with the Oxford comma and title case versus sentence case given as examples. It covers formatting conventions for headers, lists and emphasis, along with number formatting and date formatting. It also asks whether acronyms are defined on first use. The standard is the organization's own style guide, so Declan's headings and dates are judged against whichever rules his university has chosen.